**After months of weekly runs, my `oc-status/` directory in the litigation-legal plugin is full of dated folders. I assumed I had to keep them all or something would break. Is that so?**

You don't have to keep them all. In the Litigation Counsel Plugin from Anthropic's claude-for-legal repository, `/litigation-legal:oc-status` writes its status-request email drafts to folders dated by day, and the old folders accumulate. The README for `oc-status/` says that nothing needs them after outside counsel has responded and the matter history is updated. Its housekeeping advice reads: "Feel free to delete older than 30 days." Keep the condition in mind when clearing space, since the statement that the folders are unneeded applies once the reply has come in and the matter's history reflects it.